One user message can carry both the material Claude should answer from and the question about it, as two separate content blocks. In the Anthropic Python SDK, a single extra key on the first block asks the Messages API to attach the passages that support Claude's claims:

```python
content = [
    {
        "type": "document",
        "source": {
            "type": "text",
            "media_type": "text/plain",
            "data": "The grass is green. The sky is blue.",
        },
        "title": "My Document",
        "context": "This is a trustworthy document.",
        "citations": {"enabled": True},
    },
    {"type": "text", "text": "What color is the grass and sky?"},
]
```

That key is `citations`, a sibling of `source`, `title` and `context` on the document block. The text block holding the question has only `type` and `text`.